**Memo to a new teammate: how our release agent is configured in Claude Managed Agents**

You asked why the release agent's toolset looks the way it does. Here is the entry:

```json
{
  "type": "agent_toolset_20260401",
  "default_config": { "enabled": false, "permission_policy": { "type": "auto" } },
  "configs": [
    { "name": "read", "enabled": true },
    { "name": "bash", "enabled": true, "permission_policy": { "type": "always_ask" } }
  ]
}
```

First, it is an opt-in list. Setting `"enabled": false` in `default_config` turns the built-in tools off, and each `configs` entry with `"enabled": true` brings one back. This agent gets `read` and `bash` only.

Second, the two tools have different permission policies. `read` uses the default, `auto`, under which the server evaluates each call. `bash` uses `always_ask`, which pauses calls for approval, because our release manager has to look at each shell command before it executes.

You may wonder whether `auto` could cover that need, since it also pauses sometimes. It cannot. Under `auto`, a call that the server determines to be safe runs before any person sees it, and what it did may not be reversible. The pause happens when the server reaches no determination, which the event reports as `evaluated_permission: "ask"` with `reason_code: "indeterminate"`. Even that code does not guarantee a pause: it also appears with `"deny"`, meaning that the server reached no determination and did not hold the call for approval.

When you add a tool, ask whether a person must review its calls before they run. If so, give it `always_ask`.